While reviewing a newly registered Google Cloud key, a cloud engineer named Aiko notices that the record points at the wrong key. No workspace uses it yet, so she expects to correct the value with a quick edit.

The Claude API's Update External Key endpoint, `POST /v1/organizations/external_keys/{external_key_id}`, does not allow that edit. In general, an external key config's `geo` and `provider_config` become locked once any workspace references the config. Google Cloud keys carry an additional restriction: their provider and their `key_name` cannot be changed at all, whether a workspace references the config or not. Aiko therefore cannot repoint `key_name` or move this config to another provider through an update. She can still change `display_name`, which is always editable, for example to flag the record as mistaken for her colleagues.